A developer on a live sports-trivia game wants Claude Sonnet 5.5 to answer players without pausing to reason first, and reaches for the obvious off switch, `"disabled"`.

On Claude Sonnet 5.5, the value to send is `thinking: {"type": "between_tools"}`, not `"disabled"`. It makes the model respond without thinking first. Whether it works depends on effort, the `output_config.effort` setting for token spending: it is accepted at `low`, `medium` and `high`. With the Python SDK:

```python
client = anthropic.Anthropic()

response = client.messages.create(
    model="claude-sonnet-5-5",
    max_tokens=4096,
    messages=[{"role": "user", "content": "Give me a hint for round three."}],
    thinking={"type": "between_tools"},
    output_config={"effort": "low"},
)
```

At `xhigh` or `max` effort, `between_tools` returns a 400 error. Requests at those two levels must use adaptive thinking, which is the default on Claude Sonnet 5.5.